`user.message` goes out before the Python reference custom tool loop for Claude Managed Agents starts. On startup the loop reads the session history, and if the last turn recorded there is over, it ends immediately. The simple streaming loop uses the reverse order: open the stream with `client.beta.sessions.events.stream(session.id)` first, then send the `user.message`.